**`_NAME`, `_DESCRIPTION`, and `_SUPPORTED_CAPABILITIES` variables in Claude Code**

`ANTHROPIC_DEFAULT_OPUS_MODEL_NAME` sets the display name of the pinned Opus model in Claude Code's `/model` picker. `ANTHROPIC_DEFAULT_OPUS_MODEL_DESCRIPTION` sets the row's description, which otherwise begins `Custom Opus model`. `ANTHROPIC_DEFAULT_OPUS_MODEL_SUPPORTED_CAPABILITIES` holds a comma-separated list of capabilities that the pinned model supports. These companion variables apply on third-party providers such as Amazon Bedrock, and the three suffixes are equally available for `ANTHROPIC_DEFAULT_SONNET_MODEL`, `ANTHROPIC_DEFAULT_HAIKU_MODEL`, `ANTHROPIC_DEFAULT_FABLE_MODEL`, and `ANTHROPIC_CUSTOM_MODEL_OPTION`.